# Decision guide: which module of "Give Claude the right context" fits your problem?

Each module of the Claude Academy course "Give Claude the right context" addresses a different group of needs. Match your situation to one of the cases below.

**You need Claude to work with a picture or a PDF, or you want to use the same file again.** Go to "Put a file in a request". It teaches how to send Claude an image or a PDF, and it covers file reuse through the Files API.

**Your users ask questions about your documents.** Choose "Answers that point to their sources". One lesson explains how to show where Claude's answers about those documents come from. The other explains how to send only the documents that match the question a user asked.

**Request size, cost or volume is the concern.** "Count, cache, and batch" is the right module. It covers checking how large and how costly a request is before you send it, applying prompt caching to system prompts and documents, caching a conversation with many turns, and submitting hundreds of requests to Claude in a single batch.

**An AI agent has to get through a long task.** Study "Keep an agent inside its context window". Its three lessons teach efficient token use so that the agent can finish, server-side compaction to keep the agent working, and the memory tool for saving details that the agent will need later.

Caching and compaction sit in different modules. Look for both caching lessons under "Count, cache, and batch", and for server-side compaction under "Keep an agent inside its context window".